Access to Sonatype's component database from within Claude Code comes through an MCP server, and Sonatype is the party that hosts that server. The piece that makes the connection to the hosted server is a Claude marketplace plugin for scanning dependencies and evaluating open-source components, called Sonatype Guide.